Text blocks, tool definitions and the request as a whole can each carry a prompt caching setting in C# code that calls the Claude API. On text, the setting belongs to `TextBlockParam`; on a tool definition, to `Tool`; and on the request, to `MessageCreateParams`. The property has the same name on all three types, which is `CacheControl`.

```csharp
new TextBlockParam {
    Text = longSystemPrompt,
    CacheControl = new CacheControlEphemeral(),
}
```